Order matters when you prepare an end customer for Anthropic's Verification Portal: an enrollment link is created for something that must already exist. That something is the customer's user profile on Claude Platform. Besides anchoring the link, the profile labels traffic. You attach its ID to each request made on the customer's behalf, so Anthropic can tell their requests apart from yours and from other customers' requests. A ban or restriction can then target that one user profile.